A bike-shop repair-ticket summarizer lets each shop pay for its own Claude usage. Its back end trades a shop's approval code for tokens, and whenever that call times out, the developer emails the owner to ask for a fresh approval.

That email is often unnecessary. In Linked billing, a beta feature of Claude Platform OAuth that bills Claude API requests to a customer's Claude organization, an authorization code works once, yet resending it to `auth.claude.com` after a timeout is safe. Two outcomes are possible:

- The first request never arrived. A retry within the code's 5-minute lifetime succeeds.
- The first request got through. The retry returns `invalid_grant` and changes nothing.

The back end should therefore post the same code to `https://auth.claude.com/v1/oauth/token` once more. If the answer is `invalid_grant`, the next step is to check whether the shop is linked.